**Q: I've piled up a bunch of MCP servers in Claude Code that I never touch. Unused ones cost nothing until Claude calls them, right?**

Not quite. Every connected Model Context Protocol (MCP) server occupies some room in Claude's context window. The reason is that its tool names and server instructions load into every session, whether or not you end up using the server in that session.

Removing the servers you no longer use keeps that space free. List what you have, then remove by name:

```bash
claude mcp list
claude mcp remove claude-code-docs
```

Here `claude-code-docs` is an example, so substitute the name you chose when you added the server.